A dedicated window for admin work seemed like enough separation to the maintainer of a board-game rules assistant. In it she ran the following, then went back to her editor's built-in terminal to continue everyday scripting with Claude Platform's `ant` CLI:

```bash
ant auth login --profile admin --admin
```

The separation is incomplete. This sign-in makes `admin` the CLI's active profile, the one used by any command that names no profile, and her other shells use it too. Until she switches back, clients in those shells that use the active profile, such as `ant`, can run as an admin. An admin sign-in can make changes across the organization.

Running `ant profile list` before signing in shows which profile is active. Afterward she returns to it. If it was `default`, the command is `ant profile activate default`.